**Must I work out which changes went through before I resend a workspace update?**

*I'm new to the Claude Admin API. While configuring Enterprise Frontier Safeguards (beta), I got a response saying some of my changes might have been saved and others not. I started trimming the request down to the unsaved parts.*

You don't need to trim anything. Read the response's message first and carry out what it asks for. It may tell you, for example, to set `safeguards_storage` to `none` first. After that, send the same request again. Changes that were already saved aren't repeated, so the original request is the right one to send.

This doesn't extend to a create request that returns `workspace_created_incomplete`. That workspace already exists, and resending the create makes a second one.